Sometimes it is simpler to say which tools a Claude Code subagent must not have than to list each one it may use. The frontmatter field for that is `disallowedTools`, which subtracts tools from the set the subagent inherits or from the set given in `tools`, and is written in the same format as `tools`. It works on whole tools. Someone who hopes to block only pushes by writing `Bash(git push *)` in this field ends up with a subagent that has no Bash tool at all.